A Claude for Manufacturing skill may work out how many records would join under a normalization without first getting a yes from the user. Performing the join is different, and it requires approval. The first action calculates a figure while the second applies a fix. The plugin states the principle in its shared `approval-gates.md` file with the words "Computing a figure is not applying a fix."